**Q: Checking my reading of the Bio-Research plugin's problem selection skill: applying AlphaFold to work out what proteins do is a "Logic" project, and designing a new model architecture is a "Technology" one. Correct?**

Correct on both counts. In the Intuition Pumps framework of the scientific-problem-selection skill, found in Anthropic's knowledge-work-plugins repository, computational work sits under the Theory/Computation pillar, which has a Logic and a Technology dimension. Theory/Computation Logic means using computational tools to make discoveries, and applying AlphaFold to identify protein functions is its example. Theory/Computation Technology means building new algorithms or models, for instance developing machine learning architectures for biological data.